**Which products feed `attributed_list_price`**

`attributed_list_price`, the list-price value of requests attributed to a skill, draws only on request-level attribution from Claude Code, Cowork and Office Agent. claude.ai chat usage carries no request-level attribution and contributes nothing. In the Claude API's Get Skill Usage response (`GET /v1/organizations/analytics/skills`, Claude Enterprise plan, `read:analytics` scope), the field is therefore null on `chat` product rows. On ungrouped rows it covers the Claude Code + Cowork + Office Agent share only, and it is null when no attributable usage exists.